**Adopting a Slack workspace's existing Claude Tag settings in Terraform**

Writing out every workspace setting is one way to preserve a Slack workspace's Claude Tag configuration under Terraform, and importing is the other. For an import, a Claude Enterprise organization gets the workspace's `slws_` ID from List Slack Workspaces in the beta Claude Tag API. The steps then follow those for a channel: an `import` block, a generated configuration, a review and an apply. The block's address uses the type `anthropic_beta_claude_tag_slack_workspace`.